**Does disabling a Claude API key only change a label?**

I assumed that "disabled" was just a flag for admins to see and that apps using the key would keep running. Is that right?

No, disabling a key affects its traffic. When you turn a key off through the Claude API's beta Disable API Key endpoint (`POST /v1/organizations/api_keys/{api_key_id}/disable`), two things happen. The key's `status` field becomes `inactive`, and requests that use the key are refused. An app that authenticates with that key will have its calls rejected until the key is enabled again, so check what depends on the key before you disable it.